The Organization Admin role in the Claude Console is the one prerequisite for setting up Enterprise Frontier Safeguards (EFS), a beta offering on Claude Platform. A person with this role gets access for the organization by accepting the EFS terms. That step can be skipped when the Anthropic account team has already given the organization access.